# Design note: what still constrains a Claude Agent SDK agent in `bypassPermissions` mode

**Context.** Our TypeScript agent, built on the Claude Agent SDK, runs with these options:

```typescript
permissionMode: 'bypassPermissions',
disallowedTools: ["Bash(rm *)"]
```

This note records which controls remain effective in that mode.

**What the mode does.** The permission mode is one step in Claude Code's evaluation of a tool request. In `bypassPermissions` mode, every call that reaches this step is approved, except for the actions no mode auto-approves. Deny rules and ask rules are evaluated before it and therefore still apply.

**Deny rules hold.** A matching deny rule, whether it is passed as an SDK option or comes from a settings file the SDK loads, denies the call without invoking the `canUseTool` approval callback. A hook that returned `allow` doesn't reverse the denial. Our rule matches `rm *` as written, so other `Bash` calls, including `/bin/rm`, fall through to the permission mode.

**Organization-gated connectors hold.** When the organization has set a claude.ai connector tool to `ask`, each call goes to `canUseTool` despite bypass mode and despite any matching allow rule. The callback receives the reason `Your organization requires approval for this tool`. In `dontAsk` mode, which never prompts, such a call is denied instead.

**`always_ask` is not a guarantee here.** Setting a custom tool's `permission_policy` to `always_ask` in the TypeScript SDK stops every allow rule, including an `allowedTools` entry, from approving its calls. In `auto`, `plan`, or `bypassPermissions` mode, however, Claude Code can approve those calls before the callback runs. In `dontAsk` mode it denies them.

**Decision.** We block calls with deny rules and don't count on `always_ask` for confirmation in this mode.